**Q: One of my tools is really slow. Can I reply to Claude's tool call now and deliver the result afterward, and how do I tell if a model allows it?**

The Claude API feature you want is async tools: you answer a slow tool call right away and send its result later. Support is reported per model by the Models API, under `async_tools` in the `capabilities` object.

Check it before sending anything. When `async_tools.supported` is `false`, two things cause a request to return a 400 error: including the `wait_20261101` tool, or including a `tool_result` block with `status: "running"`. Either one is enough to trigger the error.